**A hardened shell profile with a tight umask can only make things safer, right? I don't see why it would matter for installing self-hosted Claude Managed Agents.**

It matters at the moment you extract the release archive. With a umask stricter than `022`, the extracted binaries lose the execute permission for other users, and the server container in the Docker Compose stack is then unable to start them.

Set the umask to `022` before you unpack. If you already extracted under the tighter setting, change it and extract the archive a second time:

```bash
umask 022
tar -xzf <archive>.tar.gz && cd <archive>/compose
```

Here `<archive>` is the archive's name without `.tar.gz`. The `.env` secrets file is a separate matter: the command that creates it applies `umask 077` inside a subshell.